A site reliability engineer likes to watch what Claude Code does in her terminal. She has heard that Claude can bundle several actions into a script, and she worries that she would lose sight of what is being run.

The feature in question is Code Mode, an experimental opt-in that Anthropic announced for Claude Code on November 12, 2026. In it, Claude writes JavaScript that makes several tool calls in one step. Visibility remains on two levels. With Code Mode turned on, the user still sees the tool calls. Pressing Ctrl+O shows the code that Claude wrote.

So the engineer can follow the tool calls as she works in her interactive terminal session, and press Ctrl+O when she wants to read the JavaScript behind them.